Claude can edit a file such as refunds.js while an export on an MCP server is still running, and it receives the export's result when that job finishes. This happens because Claude Code moves a tool call to the background right away when the server runs it as a task. The mechanism is MCP tasks, a Claude Code public beta from Nov 6, 2026.